# Code review: conversion, cleanup and errors in a Rust MCP client

Notes on a `src/main.rs` that follows the Rust version of the Model Context Protocol (MCP) "Build an MCP client" tutorial.

**Tool conversion: approved.**

```rust
fn convert_tools(tools: &[McpTool]) -> Vec<ToolDefinition> {
    tools
        .iter()
        .map(|tool| ToolDefinition {
            name: tool.name.to_string(),
            description: tool.description.as_deref().map(str::to_string),
            input_schema: Value::Object(tool.input_schema.as_ref().clone()),
        })
        .collect()
}
```

MCP's tool type differs from the one that the Anthropic Messages API needs, though the information is identical. `ToolDefinition` serializes to what the `tools` parameter expects, and a missing description is simply omitted.

**Placement: verify.** `convert_tools` is a free function, like `block_type` and `main`, and belongs outside both `impl` blocks. `impl Message` holds `user` and `assistant`. One `impl MCPClient` block holds `new`, `validate_tool_output`, `connect_to_server`, `process_query`, `request_model`, `chat_loop` and `cleanup`. Order is free but scope is not, so run `cargo fmt --check` and `cargo check`.

**Cleanup: approved.**

```rust
async fn cleanup(&mut self) -> Result<()> {
    if let Some(session) = self.session.take() {
        let _ = session.cancel().await;
    }
    Ok(())
}
```

Cancelling the MCP session here is always required. Make sure that `main` reaches this method even after a failed connection or a failed chat loop, and that no second server gets started while a session is active.

**Errors: three points to confirm.** Each `tool_use` block, which is Claude's request for a tool, needs an answer, so a rejected call goes back as a `tool_result` with `is_error` set. Errors should gain context where the client meets the process, MCP and the model API. A single failed query should be reported while the interactive session keeps running.